# Troubleshooting Claude Desktop under the Enterprise Admin Console

These entries cover Claude Desktop deployments whose users and settings are managed in the Enterprise Admin Console.

## The sign-in screen doesn't show the organization's name

**Check:** whether **Keep only your organization ID and restrictions on disk** is on. This switch, which releases before 2.7032.0 ignore, reduces the configuration copy kept on each device.
**Explanation:** with the switch on, the name can't appear on the sign-in screen until the app has downloaded the configuration.

## Anthropic receives no crash reports, although **Block essential telemetry** is off

**Check:** the same switch. After a device trims its copy, crash reporting ends at the first launch that follows. A device whose app hasn't relaunched yet still sends crash reports.
**Action:** collect logs from the affected devices yourself for support. Error stack traces and performance timings keep leaving the device while **Block essential telemetry** is off.

## A user sees a colleague's conversations

**Check:** whether the two share a computer login.
**Explanation:** conversation history is kept for each computer login and organization. It isn't separated by Claude account, so members of one organization on one login see each other's conversations.
**Action:** give each user a computer login of their own.

## History is still visible after **Log out**

**Explanation:** **Log out** doesn't delete conversation history. Where a login has to be shared, each person should still choose **Log out** from the account menu when finished, because the next person then signs in with their own Claude account. The conversations remain visible to everyone in the organization who uses that login.